An engineering-analytics company runs an agent that reads through a client's large repository overnight and writes a lengthy architecture report. It runs on Claude Opus 5, and finance has asked whether the per-token bill can come down.

Claude Opus 5.5 (`claude-opus-5-5`) is a candidate to evaluate. Anthropic launched it on September 22, 2026 as a model for long-running agentic coding and knowledge work, which describes this job. It launched at $4 / $20 USD per MTok (million tokens), against $5 / $25 USD for Claude Opus 5. Its 1M token context window gives room for the repository material, and its 128k max output tokens give room for the report.

To try it, set the model ID to `claude-opus-5-5`. Adaptive thinking on Claude Opus 5.5 is always on, so the request should omit the `thinking` field.